**I figured "write a design spec from these files" was enough of a prompt. Why would I need to say more?**

Three additions make a design spec prompt work well in Claude Cowork, and each one heads off a specific review problem. Name the section order, for example problem, goals, constraints, proposed solution, open questions and out of scope, so the output matches your review template with no reshuffling. Ask Claude to cite its sources for decisions, so nobody re-litigates what was already settled in Slack. Tell it explicitly to flag contradictions, so conflicts surface before the review instead of during it. One sentence covers the last two: "Quote the source for any decision already made and flag anything contradictory."